**`start_char_index` and `end_char_index` in Claude citations**

`start_char_index` and `end_char_index` locate a cited passage inside a plain text document sent to the Claude API. Counting begins at 0 and the end is exclusive. They appear in citations of type `char_location`, along with `cited_text`, `document_index` and `document_title`. For the document "The grass is green. The sky is blue.", the first sentence is cited from 0 to 20, and the second is cited like this:

```json
{
  "type": "char_location",
  "cited_text": "The sky is blue.",
  "document_index": 0,
  "document_title": "My Document",
  "start_char_index": 20,
  "end_char_index": 36
}
```